Several teams at a sports media company send Claude traffic through one shared gateway, which labels each request by the features it uses. After the highlights team began letting Claude Sonnet 5.5 keep talking during long clip exports, the gateway's maintainer needs a rule for spotting those requests and attaching the right notes.

Those requests use async tools on the Messages API. Their data handling terms apply to `/v1/messages` requests that use the wait tool or `status: "running"` tool results. The wait tool is the one that the application declares in `tools` for Claude Sonnet 5.5 to call when it has nothing else to do until a result arrives. Either signal is enough for the label.

The terms to note are these. Async tools are eligible for zero data retention (ZDR), with restrictions for Covered Models, while a message thread isn't ZDR eligible. They are not eligible for HIPAA.